**Import from registry config with Server Card JSON**

**Import from registry config** in the MCP Inspector web client accepts the pasted JSON of a Server Card, the static document that describes a remote MCP server. It configures the card's remotes the same way as an import from a card URL does. The first step of **Import from Server Card…**, part of the web client since Inspector 2.21.0, links to it, so it can be reached from there when the JSON is already at hand.